**Where do queries from the CARTO MCP Server execute?**

They run in the data warehouse or lakehouse that you have connected to CARTO. CARTO's listing in the Claude marketplace names six examples: BigQuery, Snowflake, Databricks, Amazon Redshift, Oracle and PostgreSQL. The listing introduces these with "such as", so it presents them as examples of connected platforms. If your team's connected warehouse is Snowflake, for instance, a query that Claude makes through the CARTO MCP Server executes in Snowflake. The server is what lets Claude run spatial analyses and work with CARTO maps and workflows, while the customer's own connected warehouse or lakehouse is where the queries run.